**Q: My long-running agent skipped a step, so I added a rule to the system prompt. That should hold permanently, right?**

Probably not, if Outtake's experience applies. Jack Hayford, engineering lead for Outtake's agent platform, said in Anthropic's July 22, 2026 article about the Claude-based Recon Agent that for long-running agents that get complicated over time, "prompts are suggestions." He described your fix as the natural response, since the prompt is the most plastic part of the agent. Slipping "when X happens, make sure you do Y" into the system prompt may work initially, he said, but as the agent runs longer, every single word in that prompt will probably be ignored eventually. Outtake's answer was to move must-do behavior into the harness guardrails.